A privacy counsel at a retail chain is assessing a pricing tool, and the legal database has returned only a handful of hits on one regime. What can he do next?

In Anthropic's ai-governance-legal plugin, the aia-generation skill, which produces AI impact assessments, has Claude state how many results the tool returned, note that coverage appears thin for that regime or topic, and offer four options:

1. Broaden the search query.
2. Try a different research tool.
3. Search the web, with results tagged `[web search — verify]` and checked against the issuing authority before anyone relies on them.
4. Flag the point as unverified and stop.

Claude then asks which one he would like. The skill leaves it to a lawyer to decide whether lower-confidence sources are acceptable.